**Comparison: stronger and weaker ways to present a price**

The proposal-builder skill in Anthropic's small-business plugin comes with a pricing method that contrasts good and poor practice at several points. Three of those contrasts follow.

**A visible basis versus a number from nowhere.** Claude is told to price from what the owner has actually charged. An industry average, a general estimate or a plausible-sounding figure gives the owner nothing to check, so they rebuild it by hand. A price with its basis shown can be sanity-checked in ten seconds.

**Decision-level lines versus cost categories.** The method shows one USD 18,650 rooftop-unit job written two ways.

| Version | Lines | What the customer can do |
|---|---|---|
| Good | Equipment USD 14,800; electrical and controls USD 2,100; roof access allowance USD 900; permit and inspection USD 850 | Cut the access allowance or supply their own permit |
| Bad | Materials USD 11,240; labor USD 7,410 | Say "too expensive" |

A single undivided number has a similar weakness, because it invites a single objection. Going to the other extreme is also discouraged: lines should match things that the customer recognizes as decisions and should not run down to fasteners.

**An anchored short menu versus an unlabeled long one.** Tiers are alternative versions of the job at different prices. Two or three work well when the customer's budget is unclear, while more than three produce paralysis. Claude marks the recommended option and gives the reason in one line, since an unlabeled menu makes the customer do the owner's job. Every tier must also be work that the owner would want to do. A cheap tier that ends in a bad outcome damages the owner once the customer picks it.